A grant writer has drafted a proposal as a doc in Claude. A board member only needs to read it and keep a copy, so she has been pasting the text into a word processor and emailing attachments.

Sharing the artifact with the Viewer access level covers this. A Viewer can open the artifact and read its comments. Viewers can also export most shared docs as Word, PDF, Markdown, HTML or plain text, and that includes people invited from outside the organization. On most artifacts, Viewers who belong to the sharer's organization can also download any files the artifact offers.

She opens the doc, clicks "Share," types the board member's email address, and picks "Viewer" under "Their access." Email invitations are in beta on Pro, Max, Ultra, Team and Enterprise plans.